# Setting up the Anthropic Terraform provider for Claude Tag

Claude Tag's Slack channel and workspace settings can be managed as code with the Anthropic Terraform provider, published in the Terraform Registry as `anthropics/anthropic`. The provider works through the Claude Tag API, which is in beta and open only to Claude Enterprise organizations.

**1. Find the organization ID.** Make the Claude Enterprise organization the active one in claude.ai, then open **Settings > Account**. The value labeled **Organization ID** goes into the provider block's `organization_id` argument.

```hcl
provider "anthropic" {
  organization_id = "<your Organization ID>"
}
```

**2. Supply the right key.** The provider needs an Enterprise Admin API key that belongs to the same organization. A check called the organization pin stops the provider when the key comes from a different organization.

**3. Leave the beta header alone.** Claude Tag API requests use the header value `experimental-claude-tag-2026-10-21`, and the provider sends it for you. The API's other rules still hold under Terraform: its setting values, rate limits, and error codes all apply.

**4. Add a second provider block if you also manage Claude Console.** A Claude Console organization and a Claude Enterprise organization are separate. Managing both calls for the provider's multiple identities, with one provider block per organization.

**5. Do the prerequisites in claude.ai.** The provider has no resource that connects a Slack workspace and none that creates a Bundle, the object that Claude Tag attaches to channels and workspaces. Both jobs can be done in claude.ai. The `anthropic_workspace` resource doesn't help with the first one, because it manages a Claude Platform workspace and is unrelated to Claude Tag.